Filling in a goals spreadsheet for a water utility's Claude API chatbot, a developer stalls at the row labeled "minutes to resolve." Changing a billing address takes moments, while untangling an unusually high bill takes much longer, and any single number looks arbitrary.

The metric in that row is average handle time (AHT): the average time the chatbot takes to resolve an inquiry. It is one of the business impact measures for a Claude support chatbot. Unlike deflection rate (typically 70–80 percent) or customer satisfaction score (4 out of 5 or higher), it comes with no fixed numeric target, because it varies widely with the complexity of the issues.

The general aim is comparative: a lower AHT than human agents. The developer can ask the support team for the agents' current average, enter that as the baseline and set the chatbot's goal as beating it.